# Decision guide: is a change to anthropic-sdk-python breaking?

Use these questions, drawn from the Anthropic Python SDK's CLAUDE.md, before opening a PR.

**Does the change alter what the code does at runtime?** If only a type checker would notice it, it isn't breaking. If runtime behaviour shifts, however subtly, it is breaking even when all signatures stay the same.

**What kind of change is it?**

- For a rename or removal, keep an alias.
- For a behaviour change users could depend on, wait for a deprecation cycle or the next major version.
- For new implicit behaviour, ship a way to turn it off.

**Does it need a major version?** Majors are rare, and a maintainer decides. A small, technically breaking change doesn't warrant one, so describe its compatibility impact in the PR.

**Has it reached every counterpart?** A fix to a sync or async twin also goes to the other twin. Stable and beta code follow the same rule: `lib/streaming/_messages.py` pairs with `_beta_messages.py`, and `resources/messages/` with `resources/beta/messages/`. Behaviour added to `create` (the `DEPRECATED_MODELS` warning is one case) belongs on `stream`, `parse` and `tool_runner` as well.

**Will CI see it?** Two checks compare the branch with a base, which is the `breaking-change-baseline` tag if the repository has one and `main` otherwise. With neither, the job skips.

- `scripts/detect-breaking-changes.py` flags public symbols removed since the base.
- `scripts/detect-breaking-changes` checks out the base's `tests/api_resources`, `tests/test_client.py` and `tests/test_response.py`, then runs `./scripts/lint` to learn whether those old tests still type-check against the branch.

A changed signature in a hand-written helper is invisible to both, so the contributor has to call it out.